Mei maintains a data pipeline and prefers buttons to typing commands in comment threads. The automated review on her latest pull request stopped partway, and she wants a one-click retry.

In Code Review, the Claude Code feature that reviews GitHub pull requests, a check titled **Code review failed** or **Code review timed out** can be run again from GitHub itself. She opens the pull request's **Checks** tab and clicks **Re-run** on the **Claude Code Review** check.

That option applies only when the pull request isn't from a fork. Mei's branch lives in the main repository, so it works for her. For a contributor's fork, the retry is a top-level `@claude review` comment from someone with write, maintain, or admin permission on the base repository. If the check's summary says a new review was queued automatically, she should wait instead.